# Failing open and failing closed in Claude Code hooks

A hook in Claude Code is a handler that runs automatically at a point in the session, such as before a tool call (`PreToolUse`) or when a prompt is submitted (`UserPromptSubmit`). On most events a broken hook fails open: if it crashes or times out, Claude Code carries out the action anyway. For a hook meant to enforce a policy, a mistyped path or a crashing script means nothing is stopped.

The `onFailure` field reverses this. Adding `"onFailure": "block"` to a `command`, `http`, or `mcp_tool` hook makes a failure block the action. It needs Claude Code v2.1.295 or later, and `mcp_tool` hooks need v2.1.328 or later.

## What "block" means on each event

A failure is treated as though the hook had exited with code 2, the code a hook uses to block an action. A failed `PreToolUse` hook blocks the tool call, and a failed `UserPromptSubmit` hook blocks the prompt. `PermissionRequest` is the exception to the exit code 2 rule: there, a failure denies the request.

Crashes are not the only failures. A hook that reaches its `timeout` has failed, and so has one whose JSON output can't be parsed or doesn't pass schema validation. A command hook that writes plain text to stdout has not failed. If you use Code Mode, timeouts on `PreToolUse` work differently.

## Where the field does nothing

On `Stop`, `SubagentStop`, `TaskCompleted`, and `TeammateIdle`, exit code 2 sends Claude back to keep working. Claude has no way to repair a hook that won't run, so `onFailure` has no effect on those four events. It also has no effect on background command hooks, meaning those that set `async` or `asyncRewake`.